**I like to check what a plugin exposes before I add it to Claude. Which tools come with Vital Care Finder?**

Vital Care Finder provides two tools, named `find_doctor` and `find_insurance_plan`. Those are the only entries under Tools on its Claude marketplace listing at claude.com/marketplace/plugins/vital-care-finder. The plugin as a whole finds and compares US doctors by specialty, medical need, location, and insurance plan, and it lets users optionally add an insurance carrier or plan to filter their results. The listing also says that the plugin does not book appointments or guarantee insurance coverage.